Reading logs from a bicycle manufacturer's project-mirroring job, a new hire sees three different-looking ID strings for things attached to Claude projects and suspects corrupted data. The company runs on Claude Enterprise, and the job calls List project attachments in the Claude Compliance API.

All three forms are normal:

- `claude_file_` starts the ID of a `project_file`, an upload such as a PDF, image or spreadsheet.
- `claude_proj_file_` starts the ID of a `project_file` in the new projects experience, where a project is one ongoing conversation that Claude coordinates.
- `claude_proj_doc_` starts the ID of a `project_doc`, a plain-text document.

So two prefixes map to the same attachment type. The prefixes help when scanning logs, while the `type` field on each entry is what selects the content endpoint: Download file content for `project_file`, Get project document content for `project_doc`.